**All our servers sit in 10.x.x.x, so I should put `10.0.0.0/8` in the Claude IP allowlist, right?**

No. `10.0.0.0/8` is a private range, and the IP allowlist (a beta feature for Claude Platform and Claude Enterprise organizations) is for public addresses only. For every covered request, Anthropic compares the public IP address of that request with your list, so internal addresses are not what gets checked.

Find the addresses your traffic uses when it exits your network, and enter those as single addresses or CIDR ranges.